**Q: From what I've seen, Meridian Connector for QuickBooks only has tools named after specific transactions, like `create_invoice`. Nothing generic, and nothing for customers or tax, correct?**

That isn't correct. Meridian Connector for QuickBooks, a plugin on the Claude marketplace that lets Claude read from and write to QuickBooks Online, has four generic entity tools, whose names are not tied to a single record type: `create_entity`, `describe_entity`, `delete_entity` and `batch_entity_operations`. Customers have two tools of their own, `create_customer` and `deactivate_customer`. Tax is represented too, by `create_tax_code_with_rates`. All seven appear in the plugin's tool list alongside the transaction-specific ones such as `create_invoice` and `create_journal_entry`.